A freelance proposal writer takes on two clients in one month, a charity and a trades business, and wonders whether to collect the same background from both.

The grant-rfp-writer skill in Anthropic's Small Business plugin describes two shapes of organization, each illustrated with a made-up example. The nonprofit is Riverbend Literacy Council, four people running adult reading programs. Its profile is heavy on program outcomes, 501(c)(3) status, board composition, audit and foundation relationships, and the material that wins is outcome data and a credible theory of change.

The contractor is Okonkwo Mechanical, which bids public-facility HVAC work. Its profile is heavy on NAICS codes, bonding capacity, past performance on comparable contracts, licensed staff and set-aside certifications, and the material that wins is past performance on similar-size, similar-scope jobs. Her two clients' profiles should be weighted along those lines.